**A token that lasts roughly an hour in EFS project setup**

Roughly one hour is the life of the token that a company serving Claude on Amazon Bedrock uses to link a customer's project with that customer's Enterprise Frontier Safeguards (EFS) user profile. The token has to be a new one, issued for that specific project, and the linking request must be sent within its lifetime. AWS returns it as `applicationToken`; an environment variable such as `APPLICATION_TOKEN` can hold it. It comes from `start-trusted-access-program-project-application`:

```bash
aws bedrock start-trusted-access-program-project-application \
  --program-identifier anthropic-efs \
  --project-identifier "$PROJECT_ID" \
  --region us-east-1
```